Anthropic's Holiday 2026 usage promotion is a limited-time thank-you for Claude subscribers. It begins on December 21, 2026 at 11am PT and ends on January 3, 2027 at 4pm PT. Within that window, usage goes twice as far on Pro, Max, Ultra, Team and seat-based Enterprise plans, for accounts that meet the offer's eligibility rules. Nothing has to be switched on, because the 2x applies by itself. From January 3, 2027 at 4pm PT, Claude usage counts at its usual rate again.